`page` is an optional string query parameter of the List RBAC Group Members endpoint in the Claude API, which is open to Claude Enterprise organizations only. It takes the `next_page` token from the previous response, and the request then returns the following page of members. With the token `eyJjdXJzb3IiOiAicmJhY19ncm91cF8wMSJ9`, the follow-up request is:

```
GET /v1/organizations/rbac_groups/{rbac_group_id}/members?page=eyJjdXJzb3IiOiAicmJhY19ncm91cF8wMSJ9
```